An HTTP 410 partway through paging Claude Enterprise per-user token usage means the cursor expired, which can happen once the underlying data refreshes, and the fix is to begin again at page one. In normal paging, each follow-up request repeats the original parameters exactly and adds `page`, set to the previous response's opaque `next_page` value. Stop when `has_more` turns false, at which point `next_page` is null. These rules govern the legacy `GET /v1/organizations/analytics/user_usage_report` endpoint, which needs a `read:analytics` API key.